**Will my workspace spend limit stop runaway usage billed to a customer?**

*We set spend limits on our org and each workspace. Do those protect customers who pay through their own Claude organization?*

No. For Claude API requests billed to a customer through Linked billing (a beta feature of Claude Platform OAuth), the spend limits that you configured for your organization and its workspaces don't apply.

Two limits on the customer's side do. One is the monthly spend cap that the customer can set for your app. The other is their organization's monthly spend limit. When the customer reaches either, the API refuses the request and doesn't bill you instead.

Your usage tier's monthly spend cap is a separate thing from the limits that you set, and it still applies to these requests.